Back from an industry conference, a business development associate has a long attendee list and a worry: many of these people are probably already in the firm's records, and adding them all would leave two entries for the same person.

The contact-import skill in the Juniper Square plugin for Claude handles this. It imports a list of people into the Juniper Square CRM, the firm's contact database, without creating duplicates. The list can arrive as a conference list, a CSV, a spreadsheet, a Preqin export or a pasted table, so the associate's attendee list is a format it reads. Duplicates are avoided because contact-import matches every row against existing contacts. The associate gives Claude the list and has the skill bring it into Juniper Square.